The `required` list is the place to look when a structured outputs request on Claude Mythos Preview or a model at version 5.5 or lower hits the 24-optional-parameter limit or returns `Schema is too complex for compilation.` Move parameters into `required` where possible. The API compiles each schema into a grammar, and an optional parameter roughly doubles a portion of that grammar's state space. When a parameter always has a reasonable default, consider requiring it and having Claude supply the default explicitly.